Virginia's DMAS MES library holds 22 per-service Medicaid manuals, according to the state Medicaid policy checklist in the fraud-detection skill of Anthropic's anthropics/healthcare repository. Each has PDFs for Chapters I–VI, Chapters I and III are shared, and the PDF URLs embed revision dates. The same checklist describes Massachusetts's MassHealth Provider Manual Series as about 50 type-specific manuals. Every type has Subchapter 4 (130 CMR regulations) and Subchapter 6 (codes), and each document is published as a PDF and DOCX pair.